Where do the seconds go in an application built on the Claude API? They go to the number of calls made, the wait before each first token (time to first token, or TTFT), the quantity of tokens written, the speed at which they are written, and work done outside the model. Fewer calls, a shorter TTFT, fewer output tokens, faster output or less outside time each means lower latency. Any Claude Platform feature, model or setting that could deliver one of those five is a candidate latency lever.